**New to this: after creating a user profile, how do my Claude API calls get connected to it? Just the chat calls?**

You connect them with the `anthropic-user-profile-id` header, and it goes on every request that you make for that end customer. Besides Messages calls, that includes token counting, Message Batches and OpenAI SDK compatibility requests.

The header's value is the profile's `uprof_` ID, such as `uprof_011CZkZCu8hGbp5mYRQgUmz9`. Your own ID for the customer doesn't belong there.

Be strict about where the value comes from. Look it up in your own record of the signed-in end customer, and never use a value that their client sends. If clients could choose it, one customer could send requests under another customer's user profile.